**Questions and answers: where Claude's code execution tool runs and what it keeps**

*What is the tool?* It is a sandboxed container in which Claude runs Bash commands and works with files as part of an API conversation.

*Which platforms offer it?* Four, all with stable status: Microsoft Foundry (hosted on Anthropic), Claude Models on Google Cloud (Anthropic managed), Claude Platform on AWS and the Claude API. If the model is Claude Mythos Preview, the platforms supporting code execution are the Claude API and Microsoft Foundry.

*Which models work with it?* From the 5.x families: `claude-fable-5-2`, `claude-mythos-5-2`, `claude-fable-5-1`, `claude-mythos-5-1`, `claude-fable-5`, `claude-mythos-5`, `claude-opus-5-6`, `claude-opus-5-5`, `claude-opus-5`, `claude-sonnet-5-6`, `claude-sonnet-5-5`, `claude-sonnet-5` and `claude-haiku-5-5`. From the 4.x families: `claude-opus-4-8`, `claude-opus-4-7`, `claude-opus-4-6`, `claude-sonnet-4-6`, `claude-opus-4-5-20251101` and `claude-haiku-4-5-20251001`. `claude-mythos-preview` is supported as well.

*Does it qualify for zero data retention (ZDR)?* No. Container data is retained for as long as 30 days.

*I never added the tool. Can code execution still run in my request?* Yes, when dynamic filtering in web search or web fetch is at work. Claude narrows the results inside the code execution environment before they reach its context window, and the API sets up that environment automatically, with no code execution entry required from you.

*Which time limits can a result report?* Two distinct ones. A Python cell in programmatic tool calling (sandboxed code calling the request's other tools) that passes 90 seconds of wall-clock time comes back as a normal result with a non-zero `return_code` and `detection_timeout` in the output. A whole tool call that overruns the maximum execution time produces the `execution_time_exceeded` error code.